# Unresolved names in a library cataloguing tool

A town librarian who codes on weekends is adding book blurbs to a Rust cataloguing tool. She copied the body of a Claude request without the top of the file, so the compiler cannot find the client or parameter types. She also has the model name written down as quoted text from an older script.

For a basic request, the Anthropic Rust SDK (beta) needs four names. `Client` sits at the crate root, and the other three live in `types::messages`:

```rust
use anthropic::{
    Client,
    types::messages::{MessageCreateParams, MessageParam, Model},
};
```

`MessageCreateParams` describes the request and `MessageParam` is one message in it. `Model` supplies the model as a typed value:

```rust
let params = MessageCreateParams::builder()
    .model(Model::ClaudeOpus5_6)
    .max_tokens(1024)
    .messages([MessageParam::user("Write a blurb for a seaside mystery.")])
    .build();
```